**What integration-management starts from**

`integration-management`, a post-closing skill in the corporate-legal plugin of Anthropic's claude-for-legal repository, initializes from whatever deal artifacts are available, such as the purchase agreement, a deal summary or a closing checklist. It connects to two files from the plugin's M&A cold-start. The skill tells Claude to read `deal-context.md` for the deal code, target, close date and deal lead. It also tells Claude to inherit any post-close items from `closing-checklist.yaml`, provided that file exists.